**Server-side Auto mode checks: deprecated setting**

**Server-side Auto mode checks** is the Claude Desktop setting that controls whether the model provider behind an LLM gateway reviews Claude's actions in Auto mode. It is deprecated in favor of **Allow Auto mode** (`autoModeEnabled`). After Claude Code's built-in safety check ends for all organizations on February 16, 2027, Claude Desktop 19.9903.1 or later asks the provider for the review even on devices where the setting is off. The exception is the review of shell commands in **Manual** mode.